Amara builds a long-running research assistant and measures each conversation's size before continuing it. Her alerting matches any error code that begins with "compaction" and files it under status 400, yet one such failure landed in a different bucket.

Her measurement uses the Claude API's `POST /v1/messages/count_tokens` endpoint, whose compaction-related codes, found in `error.details.error_code`, do not all share one status. Six arrive with HTTP 400:

- `compaction_block_ambiguous`
- `compaction_block_misplaced`
- `compaction_content_mismatch`
- `compaction_nothing_to_summarize`
- `compaction_signature_invalid`
- `compaction_tool_changes_mismatch`

The seventh, `compaction_unavailable`, is the exception and arrives with HTTP 529. Amara should match on the exact code instead of the prefix, mapping the six to 400 and giving `compaction_unavailable` its own 529 entry.